The base path `/v1/memory_stores` gives direct HTTP access to Claude Managed Agents memory stores, workspace-scoped collections of text files that persist across sessions.

```
POST   /v1/memory_stores
GET    /v1/memory_stores/{memory_store_id}/memories
POST   /v1/memory_stores/{memory_store_id}/memories/{memory_id}
GET    /v1/memory_stores/{memory_store_id}/memory_versions
```

In order, these create a store, list its memories, target one memory, and list its versions (immutable snapshots of changes). The feature is in public beta under the `agent-memory-2026-07-22` header, and adding `managed-agents-2026-04-01` to the same request returns a 400. On the command line, the counterpart is `ant beta:memory-stores ...`.